**Trimming a benchmark before switching AWS routes**

A music-venue booking service benchmarks how well each Claude model completes promoters' web forms. The nightly job loops over every model it used on Amazon Bedrock (bedrock-runtime), and the team is moving the job to Claude Platform on AWS.

Form filling here goes through the browser use tool (`browser_toolset_20260801`), in which the application runs the browser and Claude directs it via the Messages API. Claude Platform on AWS lists 11 models for the tool: Claude Fable 5.2, 5.1 and 5; Claude Opus 5.6, 5.5, 5 and 4.8; Claude Sonnet 5.6, 5.5 and 5; and Claude Haiku 5.5. That equals the 13-model bedrock-runtime list minus its two Mythos entries. The team drops Claude Mythos 5.2 and Claude Mythos 5.1 from the loop and keeps the remaining models as they are.